When the code colors in Claude Code's terminal output fight with your terminal theme, or when they slow down a screen reader, plain text may serve better. Claude Code highlights diffs, code blocks, and file previews by language unless told otherwise. The switch for that is `syntaxHighlightingDisabled`, a Boolean that starts out `false`. Put it in any settings file, such as `~/.claude/settings.json`, with the value `true` to remove the highlighting:

```json
{"syntaxHighlightingDisabled": true}
```